**Fast mode paired with savings**

Fast mode, a paid speed lever on the Claude API, becomes a fourth axis of the model x effort x thinking latency sweep when it is paired with savings that could keep total cost per task within the cost limit. A smaller model is one such saving. It is also an axis where the limit admits it, or where the user asked what it buys. If no pairing looks promising, the options table lists it as "not tried: above your cost limit", with a price taken from the Fast Mode documentation.